**Q: Code review question. A PR builds an `AnthropicBedrockMantle` client and passes a model ID with no prefix. Flag it?**

Yes, flag it. `AnthropicBedrockMantle` is the client for Claude in Amazon Bedrock, and model IDs on that route start with `anthropic.`, so an ID without that prefix doesn't match the documented form. Point the author to `https://platform.claude.com/docs/en/build-with-claude/claude-in-amazon-bedrock.md`, which shows the client in each language along with the prefixed IDs. While you are reviewing, use the same page to check three other things the PR depends on: the auth path it uses, whether the features it calls are available in Claude in Amazon Bedrock, and whether its region is listed.